**Q: I pressed `←` to send my Claude Code session to the background and got a `Background this session?` prompt. Is that just a routine confirmation I can click through?**

Read it first, because it signals something specific. The `Background this session?` dialog means the session has in-flight background work that would stop or be interrupted if you moved the session to the background, where it would appear in agent view (research preview). Examples include a running monitor, a dynamic workflow with subagents still running, and automatic replies to comments on an artifact.

Run `/tasks` to see everything that's running in the session. You then have two choices: confirm to background the session anyway and accept the interruption, or choose `Stay` to let the work finish first.